Memory store deletion and session reads behave differently when the Claude API call comes from a Claude Managed Agents (beta) cloud sandbox with `limited` networking. The session's organization is the one that runs the session.

| Call | Session's organization's key | Another organization's key |
| --- | --- | --- |
| Delete a memory store | Fails | Fails |
| Read a session | Not affected | Fails |

Some errors reach sandboxes in stages, so a restricted call that works now might still need to move out.